`--limit` on the `ant` CLI has a special meaning for five Claude Admin API lists under `ant beta:organization`: members, invites, workspaces, workspace members and API keys. On these lists it caps the number of results. Most other `ant` list commands treat `--limit` as the page size and use `--max-items` as the cap. The following command returns at most 10 members:

```bash
ant beta:organization:users list --limit 10
```